**Glean as a source of enterprise context for Claude**

Glean appears in the Claude marketplace as a connector that users can add to Claude. Its tagline is "Bring enterprise context to Claude and your AI tools." Enterprise context here means information held in an organization's own systems, and the connector delivers it through Glean's Remote MCP server. The tagline names other AI tools alongside Claude, and the listing's description extends the offer to "other MCP-enabled applications," meaning applications able to work with an MCP server such as Glean's.

Search is the first capability that Glean's listing describes. It says the connector searches across all of an organization's connected data sources, and it gives documents, wikis and code repositories as examples before adding "and more." The three named types are therefore not a complete list. The word "connected" sets the scope of the claim: the search covers the data sources that the organization has connected.

Two broader claims follow in the listing. One concerns automation: custom agent workflows, it says, enable automation tailored to a particular organization. The other is a metaphor for Glean's role. The listing invites customers to make Glean their AI assistant's "enterprise memory," and says this ensures that Claude and other MCP-enabled applications have deep knowledge of the company's context wherever the user works. Both statements are the listing's own description of what Glean offers.